**Q: Wiz's Go port of pypdf passed all its test cases, so it matched the old Python library perfectly in production, right?**

No, although it came close. Engineer Liron Levin deployed the Go PDF library, which Claude Code had migrated from Python, to production behind a feature flag. According to Anthropic's Wiz customer story, 99% of results matched the original library.

The remaining 1% required debugging against real customer data. That data was sensitive and had to stay on-premises. Levin responded by developing what his team calls "polymorphic zero-knowledge debugging," in which Claude received only redacted, structural information about a problematic file.